The skill-creator skill in Anthropic's financial-services repository gives two guidelines for reference files, the documentation that a skill loads into context as needed. The first is to avoid deeply nested references: they stay one level deep, and every reference file links directly from SKILL.md, the skill's main instruction file. The second concerns length. A reference file longer than 100 lines should begin with a table of contents so that Claude can see its full scope when previewing it.